Normalization override and precedence override are two patterns on the checklist of the Configuration Interaction Audit, stage 3 of the Claude Security plugin's attack-surface-analysis skill for Claude Code. A normalization override is configuration-loading code in which one option's value rewrites another option's value. A precedence override is a single internal variable that can be written from two sources, where one of them silently wins.